`user.define_outcome`, `user.custom_tool_result` and `user.tool_result` are the three events that a Claude Managed Agents session processes on receipt. When you send one, it is echoed back with `processed_at` already populated. That field is the ISO 8601 time at which an event finished processing. For any other event you send, such as `user.message`, `processed_at` is `null` for as long as the event is queued behind earlier ones.